**Planning the environment work for a 0.x to 1.x SDK upgrade**

A checklist for the environment side of upgrading the `anthropic` Python SDK has four items: raise Python to 3.10 or later, rewrite the `anthropic` pin, review any `httpx-aiohttp` pin, and adjust the `httpx` and `httpx2` entries (`httpx2` being the SDK's new HTTP library). No data-model rewrite appears on that list. A codebase that never left the first major version of its validation library can adopt 1.x as it stands, since the SDK continues to support Pydantic v1 alongside Pydantic v2.